**Q: Haiku 4.5 to Haiku 5.5: which size limits change, and is the knowledge any fresher?**

Three numbers move when you switch from Claude Haiku 4.5 to Claude Haiku 5.5:

| | Claude Haiku 4.5 | Claude Haiku 5.5 |
| :-- | :-- | :-- |
| Context window | 200K tokens | 1M tokens |
| Max output | 64K tokens | 128K tokens |
| Reliable knowledge cutoff | Feb 2025 | Jun 2026 |

The context window grows fivefold and the output ceiling doubles. Both max output figures are limits of the synchronous Messages API. The reliable knowledge cutoff is the date through which a model's knowledge is most extensive and reliable, so Claude Haiku 5.5 is dependable on material about sixteen months more recent.